Two sets of tools need a home in an esports league's Slack. The rulebook repository should be available to Claude everywhere, while the tools that edit match results belong to five referees.

With the Claude Tag API (beta, Claude Enterprise organizations only), each set becomes a Bundle, a named set of access for Claude, and its reach follows from where it's attached. Take a Bundle named Support tools: attached to a support channel, Claude can use it in that channel. Attached to the workspace, the same Bundle is usable across the workspace, in public and private channels alike.

The rulebook Bundle therefore goes on the workspace. The results Bundle needs more care, because a channel's members can use its Bundles through Claude. Sensitive Bundles should be attached only to private channels, so this one goes on the referees' private channel and stays off the workspace.